Updating your app or browser, or moving to Claude on the web, is worth trying when Claude asks for a website sign-in but offers no way to store it. Passkeys don't work for this purpose in some browsers and older apps. Two other explanations are possible: certain sites can't be saved, and your account may still be waiting on the gradual rollout. The missing feature is saved logins, a beta for Pro, Max, and Ultra plans in the US.